Before running an eval of a Claude application, it helps to find two extremes: the longest prompt and the longest answer that could plausibly be correct. Measuring them against the configured context window and `max_tokens` shows whether any case would be clipped. A clipped response can pass for a deliberate stop by the model, so the harness labels it `status: truncated` instead of grading it as incorrect. This comparison is the check on token and context limits.